Pasting a price spreadsheet and chunks of website code into one enormous message is how a bakery franchise's developer has been briefing the assistant that updates seasonal menus. She wants to hand over the materials themselves.

Claude Managed Agents calls these materials resources, and they belong to the session, the stateful interaction with an agent that is started at `/v1/sessions`. A resource can be a file, a repo or a memory store. For the menu job, the price spreadsheet is a file and the website code is a repo.

Resources are attached at session startup, so her code should gather the spreadsheet and identify the repo before it starts the session. The session also needs the ID of an agent created beforehand with `POST /v1/agents`, an environment (the template for provisioning the container where tools execute) and initial instructions.